Containers get recycled nightly at a video-captioning service, and three of them run the same multiagent job. The on-call engineer notices that the record of subagent work lives in one file on one disk.

That file is the journal in Anthropic's orchestration mode example, a Claude API agent loop whose Python version uses `claude-opus-5-6` and parallel subagents. Each subagent run passes through the example's journaling helper, which is backed by a local JSON file:

```python
return journaled(prompt, lambda: run_subagent(model, prompt))
```

The example is deliberately small. A harness for real workloads typically adds durable journaling, which means replacing the JSON file with a store that meets two requirements: it survives process restarts, and it is safe when writers on several machines use it concurrently. The journaling pattern carries over unchanged; the captioning team swaps out the storage underneath it.